`chat_cowork_unified_metrics` holds activity recorded while a member had Chat and Cowork unified turned on, a mode that puts Cowork's features inside claude.ai chat. It appears in the Claude API's List User Activity response (`GET /v1/organizations/analytics/users`) and splits into `chat` for chat activity and `sessions` for Cowork activity. Where Chat and Cowork unified is not available, the field is omitted from the response. The endpoint requires a Claude Enterprise plan and the `read:analytics` scope.